# Timeline: two turns of a session and the containers behind them

This sequence follows one session on the Docker Compose development stack of self-hosted Claude Managed Agents. The `ant` CLI already points at the local server, and an agent named `Quickstart agent`, on `claude-opus-5-6` with the built-in tools, exists.

**Setup.** In the `ant` terminal, look up the agent ID and the ID of the stack's environment, `compose-sandbox`. The session needs both.

```bash
AGENT_ID=$(ant beta:agents list --format raw \
  --transform 'data.#(name=="Quickstart agent").id' --raw-output)
ENVIRONMENT_ID=$(ant beta:environments list --format raw \
  --transform 'data.#(name=="compose-sandbox").id' --raw-output)
SESSION_ID=$(ant beta:sessions create --agent "$AGENT_ID" \
  --environment-id "$ENVIRONMENT_ID" --transform id --raw-output)
ant beta:sessions connect "$SESSION_ID"
```

The last command opens the session's chat view.

**First turn.** Send "Run `hostname` with the bash tool and tell me the output." The answer begins with `cma-sandbox-`, the prefix of sandbox container names. The tool therefore ran in a sandbox rather than on the host.

**Right after the reply.** With the chat still open, run this in the terminal used for `docker compose`:

```bash
docker ps --filter label=cma-server.sandbox
```

The container that the agent named appears in the output.

**About a minute after the turn ends.** That container exits. If the listing is now empty, ask for `hostname` again and rerun `docker ps` while the agent is answering.

**Second turn.** The new message starts a fresh container for the same session.

**Leaving.** Ctrl+C in the chat terminal closes the chat view, and the session keeps running.